Priya maintains an async web service that calls Claude, and she is moving it from a 0.x release of the Anthropic Python SDK to v1. After rebuilding the environment she compares the installed packages and sees that a small adapter package, which used to arrive with the SDK's optional networking extra, is missing. She wonders whether to add it to her requirements by hand.

Nothing is broken. The package is `httpx_aiohttp`, and in v1 it ships inside the SDK, so the `aiohttp` extra no longer installs it separately. The way she uses `aiohttp` support stays the same as in 0.x. She installs the extra with the same command:

```sh
pip install anthropic[aiohttp]
```

She also keeps passing `http_client=DefaultAioHttpClient()` when she constructs the client. `DefaultAioHttpClient` is one of the SDK's own re-exports, which already point at `httpx2`, the HTTP library that v1 is built on.